**My code reviewer flagged this Go line as incomplete because it has no `MediaType` or `Type`. Is anything missing?**

```go
anthropic.NewDocumentBlock(anthropic.PlainTextSourceParam{Data: "Release checklist for the billing service"})
```

Nothing is missing. When you build a document block for the Claude API with the Anthropic Go SDK's `anthropic.NewDocumentBlock`, `MediaType` and `Type` are auto-set. Your job is to supply the content field on the source struct, which is either `Data` or `URL`.

The same holds for the PDF sources, each of which is complete with one field:

```go
anthropic.NewDocumentBlock(anthropic.Base64PDFSourceParam{Data: b64})
anthropic.NewDocumentBlock(anthropic.URLPDFSourceParam{URL: "https://..."})
```

In the first line, `b64` is the PDF encoded as a base64 string. The reviewer's comment can be closed without a code change.